**Q: What's the minimal request shape that Claude Sonnet 5 won't complain about? I keep tripping over reasoning and sampling options.**

Leave both out. When a Claude Sonnet 5 request omits `thinking`, the model runs adaptive thinking, which is on by default. Manual `budget_tokens`, the older way to give thinking a fixed token allowance, is removed on this model, so delete it from your request.

Sampling parameters follow a rule that depends on the API version:

- In general, Sonnet 5 rejects any non-default value.
- On API version `2026-10-21`, it rejects any value at all, the default included.

Over raw HTTP, that version is selected by the header `anthropic-version: 2026-10-21`. A request that sends no sampling parameters satisfies both rules.